A brand writer named Oluchi has been asked to decide how a hotel group's new AI agent should sound and carry itself. Her ideas also have to end up somewhere the agent's configuration can hold them.

The agent is built on Agentforce, and the `agentforce-persona-generate` skill in the Agentforce ADLC plugin, found in the Claude marketplace, handles both halves of her task. It designs an AI agent persona, which here means identity, voice, tone, behavioral style and guardrails. It then encodes that persona into one of two destinations: Agent Script, meaning `.agent` files, or Agentforce Builder field values. The skill runs four sequenced phases.

Oluchi can use `agentforce-persona-generate` to work out the five elements of the persona and have them encoded in whichever of the two forms her team uses.